Mara runs a small wedding photography business and, while tidying her Claude account, wants to throw out a workspace she built for last season's client emails. She assumes she can pull it back out of a bin later if she changes her mind.

That workspace is a classic project in Claude, a space that groups chats with uploaded files and project instructions. Claude does not let her undo its removal. Deleting a classic project is permanent, and the project cannot be restored afterward. The same applies to everything inside it: its chats, its files and its instructions cannot be brought back either. Before she chooses "Delete" from the three-dot ("...") menu and confirms with "Yes, delete," Mara should be certain she needs none of it. If she is unsure, archiving the project is the option to use.